An engineering manager at a small software shop has to approve model spend before her team audits their multi-agent system, and she wants to see what the finished output looks like first. Anthropic's GitHub repository `anthropics/single-agent-loop-kit` keeps exactly that in `examples/support-desk/example-run/`. It is a real run of the kit's runbook on Tamberwick Home, a made-up retailer's support desk built as a router plus six subagents. The run covers a baseline and the first fold, meaning the first subagent moved into the main agent. It was kept so users can see the kit's output before they spend anything.

The folder comes with a condition. Its README says to read it after your own audit, not before, because the plan inside gives away the verdict for each subagent. Engineers on her team who want to practise the audit on this example should finish it before opening the folder.